A contractor has inherited a reporting module from a developer who left. Nothing is broken, and he has no ticket to close. He just wants a sense of where the code is weak. Having read that prompts should name files, symptoms and finish lines, he stalls, because he has no symptom to describe.

He doesn't need one. In Claude Code, a vague prompt is completely fine when the goal is exploring and there is nothing specific to fix. He can simply ask:

```text
what would you improve in this file?
```

The trade-off is that he will correct Claude a bit more as the conversation goes. Once the exploration turns up a particular bug that he wants fixed, a specific prompt becomes worthwhile again: one that names the file, describes the symptom and says what "fixed" looks like.